# Briefing: What Advolve Reported After Building on Claude

**Subject.** Advolve, a company that automates digital marketing with Claude, as profiled in an Anthropic customer case study.

**Reported results.** The case study gives two headline figures for Advolve's work with Claude. Operational work time fell by 90%. Customer return on ad spend, abbreviated ROAS, rose by 15%.

**Projections for 2025.** Two further numbers were forecasts and not achieved results. Advolve projected 10x revenue for 2025. It also anticipated scaling significantly that year and managing ad budgets exceeding $100M by the end of 2025.

**Named clients.** Co-founder João Sobreira pointed to enterprise customers as evidence for the platform. "We're trusted by some of the largest companies in Brazil, such as iFood and Cogna, validating our impact and scalability," he said.

**Effect on client staffing.** Anthropic's write-up describes the change as even more dramatic for Advolve's clients than for Advolve itself. Operations that previously required large teams ran efficiently with lean staffs on the platform, and they maintained human-level performance while doing so.

**Reading the numbers.** The items above differ in kind. The 90% and 15% figures are presented as outcomes. The 10x revenue and the $100M in ad budgets were expectations for 2025. The statement about iFood and Cogna is Sobreira's own, while the observation about lean staffs is made in the case study's narrative without a figure attached.